**`disable_parallel_tool_use: true` combined with `auto`**

`disable_parallel_tool_use` is a flag nested in the `tool_choice` object of a Claude Messages API request. Set to `true`, it switches off parallel tool use, the default behavior in which one response might hold several `tool_use` blocks, one per tool call. Alongside the `auto` type, it caps each response at one call, and Claude still determines whether to make that call at all:

```json
{
  "tool_choice": { "type": "auto", "disable_parallel_tool_use": true }
}
```